**Design note: data handling for a deploy agent that uses async tools in Claude Managed Agents**

*Context.* The agent starts a deploy that takes several minutes and drafts the release note while it runs. That overlap comes from async tools, a beta feature of Claude Managed Agents in which tool calls run while the agent continues its work. This note records the data handling terms that come with the feature.

*Zero data retention (ZDR).* Async tools are not ZDR eligible. One exception exists: self-hosted Managed Agents under Legacy ZDR. Both parts of that condition matter, because the exception names self-hosting and Legacy ZDR together.

*Stored state.* A Managed Agents session is a stateful resource, and this holds for sessions with async tools as well. The transcript of the deploy conversation stays until we delete it. If we want old transcripts gone, deleting them is a step that we have to take.

*HIPAA.* The feature is not HIPAA eligible. That status is not particular to async tools, since it covers every Managed Agents sub-feature. Creating the session without async tools would therefore leave the HIPAA status the same.

*Endpoints in scope.* The ZDR and HIPAA terms apply to these three endpoints:

| Endpoint | Covered by the terms |
| --- | --- |
| `/v1/agents` | Yes |
| `/v1/sessions` | Yes |
| `/v1/environments` | Yes |

The scope includes the agents and environments endpoints along with sessions, so the description of this agent's data handling lists all three paths.